**Manage site permissions in the Enterprise Admin Console**

**Manage site permissions** sits under **Browser site permissions** on the **Capabilities** page in the **Desktop 3P** section of **Organization settings** on claude.ai. Administrators who manage Claude Desktop on third-party (3P) from the Enterprise Admin Console click it to choose whether Claude can act on every site except the blocked ones, or only on allowed sites. The sites are added in the same dialog. Claude in Chrome, Anthropic's browser extension, uses the same site permissions as the built-in browser, and changes apply without a restart.